Trimming the spaces at either end of an old text block does not invalidate Claude's later thinking blocks on Claude Mythos 5.1 or Claude Haiku 5.5. Neither does dropping a whitespace-only text block, or resending string content as one text block. Collapsing a double space in the middle of that text does, because interior whitespace counts. The line between these cases is drawn by the Claude API's conversation check for preserved thinking, which applies on those models and the others that validate replayed reasoning against the conversation as sent.